"Finish webhook setup in GitLab" is the message Claude shows when the access token of a GitLab-synced organization plugin marketplace (beta, Team and Enterprise plans) can't manage webhooks. It contains a Webhook URL and a token displayed only once, so finish before closing it. In the GitLab project, add a webhook under Settings > Webhooks with that URL. Paste a Secret token into GitLab's Secret token field. For a Signing token (gitlab.com and self-managed 19.1 or later), select "Generate signing token" and replace the generated value with Claude's. Enable Push events and save; Test > Push events should report HTTP 200.